The `RateLimitEvent` dataclass of the Python Agent SDK, emitted when rate limit status changes, has three fields. `rate_limit_info` is a `RateLimitInfo` object describing the current rate limit state. `uuid` is a string that uniquely identifies the event, and `session_id` is a string that identifies the session. None of the three has a default value.

```python
@dataclass
class RateLimitEvent:
    rate_limit_info: RateLimitInfo
    uuid: str
    session_id: str
```